**Why a Voyage AI Python script can run with no key in its code**

Many Python examples for Voyage AI embeddings build their client without showing any credential:

```python
import voyageai

vo = voyageai.Client()
```

This works because the constructor looks in the environment on its own. A developer who prefers to pass the model API key in code can write `voyageai.Client(api_key="<your model API key>")` instead. With a key created in MongoDB Atlas, either form requires package version 0.3.7 or newer. For the argument-free form, the name that the client reads is `VOYAGE_API_KEY`, set in the shell like this:

```bash
export VOYAGE_API_KEY="<your model API key>"
```